**Code review: summarizing a List Agents response with jq**

A teammate saved the response of `GET /v1/agents`, the List Agents endpoint of the Claude API's Managed Agents beta, to `agents.json` and submitted this filter:

```bash
jq -r '.data[] | .name + " " + .model + " " + (.skills | join(","))' agents.json
```

**Comment 1: `model` is not a string.** In the endpoint's example response, `model` is an object with `"id": "claude-opus-5-5"`, `"effort": {"type": "low"}`, an `inference_geo` field and `"speed": "standard"`. Use `.model.id` for the model name.

**Comment 2: skills are objects too.** Each entry in `skills` has `skill_id`, `type` and `version`. The example shows an Anthropic skill, `{"skill_id": "xlsx", "type": "anthropic", "version": "1"}`, and a custom skill with `"type": "custom"` whose ID starts with `skill_`. Extract `skill_id` before joining.

**Comment 3: include MCP servers and tools.** An `mcp_servers` entry has a `name`, `"type": "url"` and a `url`. The example's `tools` array holds a toolset of type `agent_toolset_20260401`, with a `configs` array and a `default_config` that contains `enabled` and a `permission_policy` such as `{"type": "always_ask"}`.

**Comment 4: print the identifier.** An agent object has `"type": "agent"` and an `id` prefixed with `agent_`. Alongside the fields above, it offers `description`, `system`, `metadata`, `multiagent`, `execution_identity`, `version`, `created_at`, `updated_at` and `archived_at`, in case the summary needs more columns.

Suggested revision:

```bash
jq -r '.data[] | [.id, .name, .model.id,
  ([.skills[].skill_id] | join(",")),
  ([.mcp_servers[].name] | join(",")),
  ([.tools[].type] | join(","))] | @tsv' agents.json
```